**Client tools and server tools**

Client tools and server tools are the two types of tools in the Claude API. With a client tool, the model may produce a `tool_use` content block, you run the tool yourself with the generated input, and you can return the output in a `tool_result` content block. Server tools are different: each one has its own behavior and its own documentation, so the client-tool flow should not be assumed for them. The web search tool is an example of a server tool.